The roadmap-update skill in Anthropic's product-management plugin defines what a roadmap is for: "A roadmap is a communication tool, not a project plan." It follows that the roadmap should be kept at what the skill calls the right altitude, meaning a level of detail made up of themes and outcomes, not tasks.